**Q: My eval logs include thinking token counts for each Claude call. I've been ignoring that column during cost tuning. Is it useful?**

It does two jobs in a model × effort cost walk. First, realized thinking tokens per case, together with output tokens and tool rounds per case, are the signals you can honestly read from a single run, whereas small score differences can be pure sampling noise. Second, they test whether an effort increase did anything. Compare the count before and after you raise effort on the same model. If it did not change, the effort dial is dead for that model family, and higher settings are the same cell at a higher price.